**How to Bring Channels and Events into Chatway with the WooCommerce Customer Support by Chatway Plugin**

This guide covers the setup-related parts of WooCommerce Customer Support by Chatway, a plugin in the Claude marketplace. The steps follow one sensible order of work.

1. **Know what the plugin contains.** It includes a Chatway connector, which connects to `mcp.chatway.app`, along with six skills. The steps below use `chatway-connect-channels` and `chatway-real-time-events`. The remaining four are `chatway-ai-reply-assistant`, `chatway-customer-context`, `chatway-smart-routing` and `chatway-support-insights`.

2. **Decide which channels belong in the inbox.** A channel is a route by which customers send messages. The plugin's listing says that a single shared inbox can hold email, Facebook Messenger, Instagram DMs, WhatsApp Business and website live chat.

3. **Check what is already connected.** The `chatway-connect-channels` skill checks which channels are already linked to the Chatway inbox.

4. **Review the requirements and connect the rest.** The same skill explains what each channel requires. It connects four channels to a Chatway inbox: WhatsApp Business, Facebook Messenger, Instagram and email.

5. **Subscribe to events.** The `chatway-real-time-events` skill subscribes to Chatway MCP Events and handles the event callbacks that come in. A callback here is an incoming notice that an event has taken place. Examples of such events are a new conversation, a visitor message, an assignment, a resolution and a request for handoff to a human.